**If someone retags a session halfway through, which value do I get?**

*Say a developer starts a Claude Code session under one cost code and switches to another. What does the Compliance API report?*

A local session (one running on the user's machine) is captured as a series of Claude API calls, and its `tags` object holds whatever tags were sent with the latest retained call. The new cost code shows up only once the session makes its next call after the change.

Expect `tags` to be `{}` in cases such as these: the latest call carried no tags, the latest call was made in a claude.ai project, the session's organization isn't eligible for tags, or the organization uses a customer-managed encryption key. Local session endpoints are limited to Claude Enterprise organizations.